Ben, a consultant juggling six client repositories, turned on isolation for Claude Code's shell commands on Monday by picking a mode in the `/sandbox` panel. On Tuesday he opened a different repository and found Bash commands running without it.

The panel writes the `sandbox.enabled` key to `.claude/settings.local.json` for the current project, so his choice covered Monday's repository only. The key is a Boolean that defaults to `false`, and `true` makes Claude Code sandbox Bash commands. To sandbox every project, Ben sets it in his user settings at `~/.claude/settings.json`:

```json
{
  "sandbox": {
    "enabled": true
  }
}
```

`sandbox.enabled` can go in any settings file (user, project, local, or managed), with limits on project and local settings. The sandbox runs on macOS, Linux, and WSL2, and a value in managed settings applies over his own.